**Checking a grant before issuing an access token**

During code review, Hannah notices that a colleague's token service decodes the grant sent by a customer's AI client, reads the user out of it, and issues access immediately. Nothing confirms that the customer's login system really produced that grant.

The service is the authorization server for a Model Context Protocol (MCP) server, and the grant is an ID-JAG (Identity Assertion JWT Authorization Grant) from the MCP Enterprise-Managed Authorization extension. An MCP Authorization Server that supports the extension validates the ID-JAGs issued by the enterprise identity provider (IdP). Typically that involves:

- validating the JWT signature against the IdP's JWKS endpoint, where its keys are found
- checking the token's audience
- checking its issuer
- checking its expiration

Hannah asks for these checks ahead of token issuance, since in the extension's flow validation comes before the MCP access token is returned.